By default, the egress gateway used with a self-hosted Claude Managed Agents server can place a credential's value in one request header, `Authorization`. Permitting further headers means supplying your own list, which overwrites the default entirely. Name `Authorization` alongside the new headers for that reason. The list is `egress.swap_header_names`, or `CMA_EGRESS__SWAP_HEADER_NAMES` as an environment variable, and the server won't start with it unless `egress.gateway_enabled` is `true`.